**The `extensions` field in MCP capabilities**

The `extensions` field of the capabilities is where a Model Context Protocol (MCP) client and an MCP server each declare which extensions they support. Extensions are always opt-in, so a client uses one only if both sides have declared it. A client puts its `extensions` in the `io.modelcontextprotocol/clientCapabilities` that it sends in each request's `_meta`, and it reads the server's `extensions` from the `server/discover` response.